**Q: I'm new to cloud finance. Companies already get a bill and have tools to read it, so what problem is Pelanor supposed to solve?**

Anthropic's case study on Pelanor, a Claude-powered cloud cost platform, says enterprise cloud costs have become "a black box." Companies spend millions on shared Kubernetes clusters, databases and AI workloads, yet they cannot figure out which teams, products or customers drive those costs. Traditional FinOps tools, the software used to manage cloud spending, show only billing summaries, according to the case study. Its example is a $50,000 spike that such tools cannot connect to the feature launch or customer surge that caused it. The case study says this leaves finance teams budgeting blind and engineers deploying code without understanding its cost impact.